A property management firm automates maintenance with scheduled agent runs. One run escalates overdue repair tickets. Another writes a weekly vacancy report and emails it to owners. A third files tickets and also produces a building condition report. How should each begin?

In Claude Managed Agents (beta), the choice is between `user.message` and `user.define_outcome`, the event that sets a task and rubric for graded revision.

The escalation run only changes records in an outside system, so it starts with `user.message`. Filing and closing tickets would be treated the same way. The vacancy run produces an artifact, so it keeps an outcome even though it then emails the report; posting it would change nothing. The third run does both kinds of work, and in that case the artifact decides, so it uses an outcome.